Multiple-choice testing takes a different form on two bar exams. On the NextGen Bar Exam it comes in integrated multiple-choice and short-answer question sets of that exam's own design, and these take the place of the MBE. On the traditional UBE it is handled by the MBE itself, short for Multistate Bar Examination. This distinction is drawn by the bar-prep-questions skill, part of the law-student plugin in Anthropic's claude-for-legal GitHub repository.